**A colleague told me AGENTS.md just doesn't work in Claude Code if you run on Amazon Bedrock or turn telemetry off. Is that true?**

That describes older versions. Direct reading of `AGENTS.md` needs Claude Code v2.1.277 or later, but before v2.1.281 some sessions still read only `CLAUDE.md` files. Sessions on Amazon Bedrock and sessions with telemetry disabled were examples. If you're on one of those versions, update Claude Code.

When updating isn't possible yet, create a `CLAUDE.md` beside your `AGENTS.md` and import it there:

```markdown
@AGENTS.md
```

The affected sessions do read `CLAUDE.md`, so the import gives Claude your `AGENTS.md` instructions.